**Should a nonexistent path just return an empty string?**

*My handler for Claude's `str_replace_based_edit_tool` got a `view` for `config/settings.py`, which someone deleted last week. My plan was to send back `""` and move on. Fine?*

Send an error instead. When Claude uses the text editor tool on the Claude API to view or modify a file that doesn't exist, your application returns a `tool_result` block with `"is_error": true` and a message such as "Error: File not found". The rule covers attempts to modify the file as well as attempts to read it. The block goes in a `user` message and reuses the ID of the tool call:

```json
{
  "role": "user",
  "content": [
    {
      "type": "tool_result",
      "tool_use_id": "toolu_01A09q90qw90lq917835lq9",
      "content": "Error: File not found",
      "is_error": true
    }
  ]
}
```